**Q: Two-line version please: what must I get right for the fallback credit discount to even be possible?**

Two things: the header on the original request, and the clock. Fallback credit is the Claude Platform beta that spares you a second cache write when a refused request is retried on another model, and it works through a credit token that comes with the refusal.

1. A refusal carries a token only when the request that was refused had the beta `fallback-credit-2026-07-01`. Put it on every request that might be refused.
2. The token expires after 5 minutes. A retry sent later than that pays the cache write price.

A request that went out without the beta produces a refusal with no token, so there is nothing to redeem.